Dan's Claude account uses a nickname, so the completion badge he earned on Claude Academy reads "Danny B." He has already pasted the badge's link into three job applications and fears that correcting the name will break those links.

Claude Academy lets him rename the badge whenever he likes. Dan goes to Your learning, the page listing his earned badges, opens the badge in question, and chooses "Edit name". He then enters his full name.

The public verification link, the address anyone can visit to confirm that a badge is genuine, stays identical after a rename. The links in his three applications therefore continue to work, and he has nothing to resend.